**Choosing an SDK class for a tool that takes files from Claude**

Suppose a user asks Claude to save a PDF to a folder in your product, and a tool on your connector's MCP server has to receive that PDF. The library must support MCP revision 2026-07-28 and must let a tool return an `input_required` result with your own `_meta`. The transfer depends on the experimental extension `io.modelcontextprotocol/files`, which may change in breaking ways. For this job, in TypeScript or in Python, build on the MCP SDK's low-level `Server`.